**Getting custom rates onto a Bedrock profile**

Traffic sent through an Amazon Bedrock application inference profile picks up the custom rates of its underlying model after Claude Code has worked out which model that is. Claude Code finds out through the `bedrock:GetInferenceProfile` lookup or through a `modelOverrides` entry like this one for Opus 4.6:

```json
{
  "modelOverrides": {
    "claude-opus-4-6": "arn:aws:bedrock:us-east-1:123456789012:inference-profile/example"
  }
}
```

With the profile resolved, the rates come from that model's row under `overrides` in `modelPricing`, the managed-only pricing key available from v2.1.242.